**Troubleshooting: a Claude Managed Agents session will not stop, or will not move**

These entries apply to Claude Managed Agents (beta).

**The session still shows `running` after `user.interrupt`.** The interrupt event cuts off the model response at once, but a tool call in flight can finish first. A workflow run can also keep the status at `running`, since interrupts do not end runs. Otherwise the session becomes `idle` and picks up again with your next message.

**Archiving or deleting the session is not possible.** Both operations require a session that is not running, so wait for `idle`. Archive it if you want the history kept and new events blocked. Delete it to permanently remove the record, events and sandbox.

**Work continues after the agent or deployment was archived.** Running sessions outlive both actions. Archiving a deployment ends its schedule for good, and pausing one blocks scheduled runs while leaving manual runs available, but sessions already under way must be interrupted separately.

**Spend is higher than the budget.** A budget caps spend at public list prices by pausing the session and every thread. Requests in progress at that moment can complete, and their tool calls execute, which can carry the total past the cap. A deployment budget is also applied per session, to each one the deployment starts.

**Sessions stalled after IP allowlisting (beta) was turned on.** The allowlist rejects requests from unlisted addresses on covered endpoints. Match the symptom to the omission:

- Sessions waiting on a tool result or approval stay paused: the servers that send those are unlisted.
- Sessions stay queued or stop progressing: self-hosted sandbox workers, or the sandboxes they launch, are unlisted.
- An interrupt cannot be sent: the person or script sending it is unlisted, so the session keeps running.